**Q: I'm filling in a "thinking mode" column for five Claude models: Fable 5.2, Opus 5.6, Sonnet 5.6, Haiku 5.5 and Haiku 4.5. What goes in each cell?**

Write "Adaptive (always on)" for Claude Fable 5.2, Claude Opus 5.6 and Claude Sonnet 5.6. Claude Haiku 5.5 gets "Adaptive", without the always-on qualifier that those three carry. Claude Haiku 4.5, the legacy model, is the odd one out and gets "Extended". A footnote will help your readers: adaptive thinking lets the model decide how much to think, steered by effort, while extended thinking is the manual mode found on earlier models, where the developer sets `budget_tokens`. All four current models on your list are adaptive.